**Is token-budget tracking something I switch on?**

*I'm on Claude Opus 5.6. Which setting makes the model aware of how many tokens it has left in the conversation?*

What you're describing is called context awareness, and it depends on which model you use. Claude Haiku 4.5 and Claude Sonnet 4.5 are the only two Claude models that have it, so Claude Opus 5.6 does not. A context-aware model follows how much of its context window remains as the conversation grows, a quantity known as its "token budget," and manages its tasks against that remaining space. Before choosing between the two, note that Claude Sonnet 4.5 is retired on Anthropic-operated platforms, while partner-operated platforms set their own retirement schedules.